Scheduled deployments and env-var (environment variable) vault credentials for Claude Managed Agents were announced in June 2026, according to `examples-bank.md` in Anthropic's launch-your-agent repository. That file, collected on 2026-06-14, attributes the announcement of both features to a post on the Claude blog titled "What's new in Claude Managed Agents".